**Is thinking between tool calls what makes multi-step tool use possible in Claude, or are those two different things?**

They're different things. Claude can chain tool calls with interleaved thinking or without it. Interleaved thinking, the reasoning Claude does between calls, changes where thinking appears in the turn.

Picture a task in which Claude fetches a product record and then a supplier record. Thinking once, Claude reasons at the start of the turn, makes the first call, and goes straight on to the second. Interleaving, a model such as Claude Opus 5.6 can pause over the product record before requesting the supplier. Both versions complete two calls. The feature is part of adaptive thinking, on by default in the Messages API and always on in Managed Agents.